To keep Claude from receiving SharePoint files, OneDrive files, emails or attachments that carry certain Microsoft Purview labels, an organization on a Claude Enterprise plan has an Owner or Primary Owner connect its Microsoft Entra tenant and select the labels. All work or school accounts from that tenant are then subject to the check, while personal accounts and accounts from other tenants are not. The feature is the sensitivity labels control in Claude's Microsoft 365 connector.